Avoiding a denied claim starts with confirming Medicare coverage before the procedure is done or the equipment is prescribed. A physician might ask Claude, "What are the medical necessity criteria for home oxygen therapy in California?" A prior authorization specialist preparing a request has a related need: the coverage criteria and the documentation standards that apply. Both kinds of research are suited to Claude's CMS Coverage connector, provided the service falls under Medicare Part B, the only part of Medicare it covers.